A greeting-card shop's verse generator has a "wildness" slider, and it also feeds the model the opening words of each poem so that the model carries on from them. This is its Claude Haiku 4.5 request:

```json
{
  "model": "claude-haiku-4-5",
  "max_tokens": 16000,
  "temperature": 0.9,
  "messages": [
    { "role": "user", "content": "Write a birthday verse." },
    { "role": "assistant", "content": "Another year," }
  ]
}
```

Both habits should be dropped for Claude Haiku 5.5. The sampling parameters `temperature`, `top_p` and `top_k` come out of requests. Assistant prefill, meaning a final assistant turn for the model to continue, is replaced by ending `messages` with a user turn:

```json
{
  "model": "claude-haiku-5-5",
  "max_tokens": 16000,
  "messages": [
    { "role": "user", "content": "Write a birthday verse that begins: Another year," }
  ]
}
```